**A refusal is not a safety net for unfinished runs**

Counting on the server to protect unfinished work is risky in Claude Managed Agents (beta). Say a cleanup job removes sessions that look finished, and one of them still has a dynamic workflow run open (a multi-thread job its agent started). An archive or delete sent then might go through and end the run's work. The other possibility, regardless of the session's reported status, is a 400 whose `error.details.error_code` can read `"workflow_run_open"`. Since either can happen, the job should send neither request while that work is wanted.